Late one evening, the author of a screenwriting feedback tool tries to coax Claude Opus 4.8, inside the Claude phone app, into reciting the instructions it was given. The aim is to study how those instructions are worded, and the results come out patchy.

No coaxing is required, because the text is published. The system prompt, meaning the instructions the model runs with, appears in the system prompts release notes, where the anchor `#claude-opus-4-8` jumps to this model's entry:

```
https://platform.claude.com/docs/en/release-notes/system-prompts/overview#claude-opus-4-8
```

The scope matters when reading it. This is the system prompt that Claude Opus 4.8 uses on claude.ai and in the Claude apps. The author can read the wording there directly and stop rebuilding it from chat replies.